A student fixes a typo in her own plugin's listing, but the pull request is blocked by an error in somebody else's entry, a defect that was already on the base branch. The maintainer wants to stop this from happening.

He can set `scope-errors-to-changed` to `true` on the `validate-plugins` action from anthropics/claude-plugins-community; it defaults to `false`.

```yaml
        with:
          scope-errors-to-changed: "true"
```

The setting affects invariants, the action's coded policy rules. A violation of a per-entry invariant (I3–I6, I8–I11) on an entry that the PR did not change is downgraded from ERROR to WARNING, so a preexisting base-branch defect cannot block an unrelated PR.

Two caveats apply. The whole-marketplace invariants I1, I2 and I7, which carry no entry name, get no downgrade and always error. Enabling `fail-on-warnings` defeats the downgrade.